`branch_scan` is the probe file setting that, when `true`, sends the ci-review skill of the Claude Security plugin for Claude Code to its branch scan step. There the skill follows the scan-codebase recipe over the whole repository, unscoped, setting `focus` by the recipe's size gauge. Once the recipe's redactor has finished, and if a report was rendered, it writes the completion mark `CLAUDE-SECURITY-COMPLETE`. It then reports in a few sentences what was scanned, how many findings there were, and the stamped verification status.